`quickEntryDefaultShortcut`, the key that sets the default Quick Entry shortcut in Claude Desktop on third-party (3P) deployments, accepts three kinds of value:

- A combination that pairs `Ctrl`, `Cmd` or `Super` with `Alt` or `Shift`, plus one key other than `Insert`, `Capslock` or `F5`. The names are case-sensitive.
- The string `off`, not `false`, for no shortcut.
- `double-tap-option`, on macOS only.

Claude ignores any value that it does not accept and behaves as if the key were unset. While Claude runs, other apps do not receive the shortcut, so pick one that users do not need elsewhere.